**How many candidates to pull, and how to avoid duplicates**

Lena merged results from her vector search and her keyword search by joining the two lists. The same passage now reaches Claude twice in her museum-archive assistant, and she is also unsure how deep each list should go.

The hybrid search function `retrieve_advanced`, written in Python in the Claude Cookbook guide "Enhancing RAG with contextual retrieval" (September 13, 2024), settles both points. It recalls 150 candidates from semantic search and 150 from BM25 keyword search in Elasticsearch. Every chunk is identified by the tuple `(doc_id, original_index)`, and the union of both lists is deduplicated before any scoring happens.

```python
num_chunks_to_recall = 150

semantic_results = db.search(query, k=num_chunks_to_recall)
ranked_chunk_ids = [
    (result["metadata"]["doc_id"], result["metadata"]["original_index"])
    for result in semantic_results
]

bm25_results = es_bm25.search(query, k=num_chunks_to_recall)
ranked_bm25_chunk_ids = [
    (result["doc_id"], result["original_index"]) for result in bm25_results
]

chunk_ids = list(set(ranked_chunk_ids + ranked_bm25_chunk_ids))
```